`zoom_events_access_links:read` and `zoom_events_access_links:write` are Zoom Events classic OAuth scopes (app permissions) for an event's access links, and each has an `:admin` variant with the same APIs. The classic scopes reference in the partner-built Zoom plugin (`anthropics/knowledge-work-plugins`) assigns Get event access link and List event access links to the read scopes. It assigns Create event access link, Update event access and Delete event access link to the write scopes.